**Get External Key (Claude API, beta)**

Get External Key is an endpoint in the beta organization part of the Claude API reference. Its route is `GET /v1/organizations/external_keys/{external_key_id}`, and it retrieves a single external key config by ID. The config is one that belongs to the caller's organization. A successful call returns a `BetaExternalKey` object describing that one CMEK config, including details such as its display name and provider settings.

```
GET /v1/organizations/external_keys/{external_key_id}
```